**Delegating work that depends on everything discussed so far**

Some side tasks in Claude Code only make sense with the whole conversation behind them, and briefing an ordinary subagent that begins with fresh context would take too much explanation. At other times you want to explore a few alternative approaches side by side, each beginning from an identical point. Both needs are met by a kind of subagent that carries over the full conversation up to now. Claude Code calls it a fork.